**Q: Am I better off holding my Max-to-Ultra upgrade until renewal day? I assume the extra Claude API credit only starts with a fresh cycle.**

That assumption is off: upgrading from Claude Max to Ultra delivers prorated API credits right away. After that, the Claude Console organization linked to your plan receives $200 USD each billing cycle, up from the $100 USD that Max includes.

Check how you subscribe before counting on a date, though. For subscriptions through Google Play, the $200 USD credit arrives later, by your next renewal at the latest. Unused credits expire at the end of each billing cycle (monthly for annual plans) and don't roll over.